Building a complex agent that runs for a long time on the Messages API means writing the tool loop and managing conversation history in one's own code. Claude Platform offers a way to hand that work over. Anthropic operates the tool loop, orchestrates multiple agents, and provides sessions that hold history and files. This prebuilt harness on managed infrastructure is called Claude Managed Agents.